**Besides the URL, what do the other fields on the Claude Console telemetry destination form mean?**

A destination is where the Claude API sends its own OpenTelemetry spans (beta), and four more fields shape it. Request headers holds your backend's auth header; values are write-only after you save. Workspaces can be All, selected, or all except. Maximum content size is optional: left empty, it allows up to 8 MiB per span, and you should lower it for backends with small field limits. Content mode is either Metadata only or Full content. That choice is independent of the SDK's `traces.content_mode`, so changing one does not change the other, and you should set each deliberately.